A hook is something Claude Code runs when a given event occurs, such as before a file edit, whether or not Claude is following a skill. That makes hooks the right home for a rule that must hold every time. If Claude follows a skill (a `SKILL.md` file of instructions) at first and later skips such a rule, move the rule out of the skill and into a hook, defined in a settings file or in a plugin's `hooks/hooks.json`.